**Same status code, different reaction in a Managed Agents tool client**

A 400 can end the Claude Managed Agents Python reference loop or merely produce a log line. When it answers an attempt to stream events, retrieve the session or list history, the loop (beta, Python 3.11+, `anthropic` 2.19.0+) raises it, as it does every 4xx except 408, 409 and 429. When it answers a reply being delivered, a retry could not change the outcome, as with an archived session, so the loop prints `Send refused, so dropping it` and moves on. Only 401 and 403 are raised on that path, which is `sessions.events.send`.